`trade-study-report` in the Claude for Manufacturing plugin produces four outputs. The first is the scored comparison table of options against criteria. The second is the sensitivity analysis, covering flip points where the winner changes, the most decision-sensitive criterion, and the winners regime by regime. The third is the decision memo. The fourth is the constraint compliance summary, which lists disqualified options apart from the ranked ones, each with the requirement it violated.